**Is the Claude Code extension for VS Code just a chatbot?**

*My understanding is that it only answers questions and I paste the suggestions into my files myself. Right?*

No, it acts on your project directly. Through the Claude Code extension for VS Code, Claude can read the files in your project, create new ones, edit existing ones, and run commands. If you ask it to fix the typos in the open file, it changes the file.

Be aware of the default: on v2.1.283 or later, conversations start in auto mode, a permission mode in which Claude makes that edit without asking first. Switch to Manual mode if you want to approve each edit before it happens.